Counting the actions offered to a florist's supplier-ordering agent, a developer finds 27 and notices that nothing attaches a file, runs a script or shows page logs. It looks like a misconfigured request.

The request is fine. Claude's browser use tool (`browser_toolset_20260801`) has four optional member tools whose `enabled` setting defaults to `false`, for two kinds of reason. `javascript_exec` and `file_upload` are off because they widen what a manipulated page could make Claude do. `read_console` and `read_network` are off because not every browser automation stack can supply those logs, and because they widen the page-controlled content that reaches Claude.

The first pair concerns actions, and the second concerns input and availability. An agent that only fills carts and order forms can leave all four disabled. Any of them is turned on through `configs`, and only when the application's automation implements it and the task needs it.